The SurveyMonkey plugin for Claude includes eight tools for building and editing surveys. Three of them concern the survey as a whole: `generate_survey_plan`, `create_survey` and `update_survey`. One, `add_page`, concerns survey pages. The remaining four work on questions and are named `add_question`, `edit_question`, `delete_question` and `reorder_questions`. All eight appear in the tool list on the plugin's Claude marketplace page.